**Q: I'm building my first RAG app with Claude on Amazon Bedrock. Can I just split my documents any old way and focus on the prompt instead?**

Splitting deserves real attention. Text chunking, which means breaking source documents into pieces, is one of the most critical steps in building a RAG (Retrieval Augmented Generation) pipeline, as the Claude Academy course "Claude with Amazon Bedrock" teaches. The chunks that get retrieved are what end up in your prompt. With a poor chunking strategy, irrelevant context gets inserted into the prompt, and the answer can come out completely wrong. How you break up documents directly affects the quality of the whole system. Aim for chunks that keep semantic coherence, meaning the text in each one belongs together, and that give useful context when they are retrieved.